`CMA_RISK_DETECTION__SERVE` is a line to look for in `.env` when a self-hosted Claude Managed Agents server on Docker Compose shows no risk detection in its console. If `.env` sets it, delete that line and follow the Docker Compose restart step. The settings file can cause the same symptom: when `risk_detection.serve` is `false` there, remove the setting and apply the change. The server may also be on a release that lacks risk detection, and the fix for that is an upgrade.